Does the gateway that carries your model traffic turn away streamed requests? For an `anthropic-messages` model gateway, a yes means one more change when self-hosted Claude Managed Agents is upgraded from version 0.16.0 or older, because model calls made by the new release may fail against it. The change is a single setting: give `inference.gateway.streaming` the value `false`.